**Q: I switched Claude Desktop on 3P's Foundry credentials card to Entra ID sign-in and the API key box vanished. Is that a bug? And is the base URL mandatory?**

It's intended. With in-app Entra ID sign-in, the API key field is hidden, and you fill in the Azure AI Foundry resource name, the Entra ID tenant ID, the Entra ID client ID and the sign-in flow. The flow takes `browser` or `broker`, or stays empty for the default device-code flow. The API-key approach is the reverse: you enter the resource name and API key, and the Entra ID fields are hidden. **Azure AI Foundry base URL** is optional under both approaches and is for routing requests through a gateway.